A patent-search aid built on `claude-opus-4-8` has a switch statement with a case for each browser action its team has coded. One afternoon a call arrives for an action with no case, and the default branch simply returns nothing.

Silence is the wrong answer in the browser use tool (`browser_toolset_20260801`), where every call to a member tool needs a result. When the executor, the code operating the browser, has disabled a member or never implemented it, the reply is an error result naming the unavailable member:

```json
{
  "type": "tool_result",
  "tool_use_id": "toolu_013h2Q55HcNwVyapSpy2s5ZG",
  "toolset_name": "browser",
  "is_error": true,
  "content": "Error: javascript_exec is not enabled in this environment."
}
```

The default branch can build this message from whichever member name was requested. Claude reads the text and adapts, whereas an unanswered call makes the Claude API reject the next request with `invalid_request_error`.